**Worked example: a security audit with a 100,000-token task budget**

This example follows the countdown of a Claude API task budget (beta, header `task-budgets-2026-03-13`, on supported models such as `claude-opus-5-6`). A task budget is an advisory token allowance for one agentic turn, set in `output_config`. Here the setting is `task_budget: {type: "tokens", total: 100000}`, the only tool is `bash`, and the user asks: "Audit this repo for security issues and report findings." The token counts are illustrative.

**First request.** The client sends the user message alone. Claude thinks, asks to run `cat package.json && npm audit --json`, and stops with `stop_reason: "tool_use"`. Thinking and the tool call add up to 5,000 tokens, leaving about 95,000.

**Second request.** The client executes the command and sends the history again with a `tool_result` of 2,800 tokens appended. That output is content Claude has never seen, so it is deducted. Claude then uses 4,000 tokens on more thinking and a second call, `grep -rn "eval(" src/`. The charge is 2,800 + 4,000 = 6,800, and about 88,200 remain.

**Third request.** The grep output, 1,200 tokens long, is appended to the full history. Claude produces a 6,000-token findings report and stops with `stop_reason: "end_turn"`. This request costs 7,200, which brings the countdown to about 81,000.

The three requests form one turn, since the second and third only resolve tool calls, and so the countdown runs continuously through them. Adding the charges gives 5,000 + 6,800 + 7,200 = 19,000 tokens of the 100,000. Over the same stretch the client transmitted roughly 20, 7,800 and 13,000 input tokens, about 20,820 altogether. The user's message went over the wire three times and the first assistant message twice, yet each entered the budget once.